**Q: Pre-launch checklist for our hand-written async tool loop (Claude Messages API, Python). Failed requests are covered. What else can cut the loop short while background work is still going?**

Stop reasons can. A stop reason is the API's explanation of why Claude's response ended, and some of them end an async tool loop early. `refusal` and `max_tokens` are two examples, not the full set, so don't hard-code only that pair. For `max_tokens`, raise the `max_tokens` value and run again.

Any early exit can leave slow calls running, so put cleanup where it always executes:

```python
try:
    run_loop()
finally:
    end_running_calls()
```

Both functions are yours: `run_loop()` drives the conversation, and `end_running_calls()` adds unsent final results to `messages`, stops the remaining work, and closes each running call with a `failed` result.